`Read-only file system` on Linux or WSL2, or `Operation not permitted` on macOS, is the error this command produces when Claude runs it from a Claude Code session started in `~/my-app` with the sandbox on:

```bash
touch ~/notes.txt
```

Approving it doesn't change the result, since the home folder lies outside the writable folders. By contrast, `touch notes.txt` succeeds and puts the file in `~/my-app`. The block comes from Bash sandboxing. In auto mode the write is stopped too, though Claude can then run the command again outside the sandbox with no request to you.